Fans of a long-running audio drama compiled 650,000 words of episode transcripts, and a hobbyist wants to drop all of it into one prompt for a lore-question bot. His rule of thumb, remembered from older models, says a million tokens covers about three-quarters of a million words, so he expects room to spare.

That estimate is too generous for Claude Opus 5.5. Its context window is 1M tokens, but on the current tokenizer, which arrived with Claude Opus 4.7, 1M tokens corresponds to roughly 555k words or 2.5M Unicode characters. The figure of about 750k words per 1M tokens applies to models from before that tokenizer.

At 650,000 words, the transcripts exceed the approximate capacity by around 95,000 words. He should plan around 555k words or 2.5M characters for Claude Opus 5.5 and trim or divide the collection accordingly.